The `created_at` range parameters bound the Compliance API remote session list in time for Claude Enterprise organizations. Four operators exist, `gte`, `gt`, `lt` and `lte`, and each takes a timestamp in RFC 3339 format. This cURL request uses `created_at.gte` to list sessions created since the start of June 1, 2026 (UTC), 100 per page:

```bash
curl --fail-with-body -sS -G \
  "https://api.anthropic.com/v1/compliance/apps/sessions/remote" \
  -H "x-api-key: $ANTHROPIC_COMPLIANCE_ACCESS_KEY" \
  -H "anthropic-version: 2026-10-21" \
  --data-urlencode "created_at.gte=2026-06-01T00:00:00Z" \
  --data-urlencode "limit=100"
```